**Reading `type` and `labels` in `purview_sensitivity_labels`**

`purview_sensitivity_labels` gives an uploaded file's Microsoft Purview sensitivity labels in the Compliance API's Get chat messages response, and its `type` and `labels` must be read together. A `type` of `found` with an empty `labels` list is the only result meaning that the file had no label. A `type` of `found` taken alone does not mean that the file had one. A rule that looks for labeled files must therefore test the entries of `labels` and not only `type`. When `type` holds a value the client does not recognize, treat the answer as not known.